`spellcheck` is a Claude Code interface setting that underlines misspelled words in the prompt input. It relies on a spell checker that you install yourself. The key can go only in user settings (`~/.claude/settings.json`) or in managed settings deployed by an organization, and not in the project file `.claude/settings.json` or the local file `.claude/settings.local.json`.